Ending a self-paced `/loop` in Claude Code, and cancelling the wakeup still waiting to fire, takes one field on v2.1.202 or later:

```typescript
const input = { stop: true };
```

Signalling that a wake-up found no change is a separate matter, handled by setting `noop` to `true`. These two flags, `stop` for cancelling and `noop` for an uneventful wake-up, belong to the `ScheduleWakeup` tool, typed as `ScheduleWakeupInput` in the TypeScript Agent SDK.